HIPAA readiness on the Claude API is enforced at the organization level. Non-HIPAA workloads running in a HIPAA-enabled organization are subject to that enforcement too and might get `400` errors. One organization should therefore not be shared between HIPAA and non-HIPAA workloads; use a separate organization for workloads that do not require HIPAA readiness.